**`endpoints.chatChannels.listUsersChannels` in Zoom Rivet**

`teamchatClient.endpoints.chatChannels.listUsersChannels` is one of Rivet's typed wrappers for Zoom API calls, reached through the `endpoints` property of a `TeamChatClient`. The Zoom plugin's getting-started pattern, in Anthropic's knowledge-work-plugins repository, shows it as a common extension to the basic bootstrap. Called with `userId` set to `"me"` inside a `path` object, it lists the user's channels.

```javascript
const channels = await teamchatClient.endpoints.chatChannels.listUsersChannels({
  path: { userId: "me" },
});
```